A university's IT coordinator is asked to script phone service for dozens of seminar rooms and first needs to know how much of the job can be automated.

The place to look is the Zoom Rooms tag in the Zoom Phone API reference, a file in the rest-api skill of the Zoom plugin for Claude (GitHub repository anthropics/knowledge-work-plugins). That tag contains 10 operations, and every one of them has a path that begins with `/phone/rooms`.

Together they cover the rooms themselves (listing, adding, getting, updating and removing Zoom Rooms) and two things attached to a room: calling plans and phone numbers, each of which can be assigned or removed. The reference is meant for endpoint discovery and inventory, and scopes are defined per operation, so the coordinator should confirm exact scopes on Zoom's API Hub operation pages before implementation.